**Loops in Claude Tag**

Claude Tag users can ask Claude to create loops, which handle cyclical tasks on a schedule or in response to unusual changes. Claude can also help design a loop: a user can ask @Claude what repetitive jobs it has seen in their Slack channels and how it can help. Anthropic's data team reported on August 13, 2026 that it had implemented loops for proactive readouts before a weekly standup, test monitoring, observability, and triage.